Priority Tier ranks above all other traffic on the Claude API: requests assigned to it are prioritized over every other request. The practical benefit is that "server overloaded" errors are minimized, peak times included. Access is narrow. An organization can use Priority Tier only if it already holds a capacity commitment, and only through that contract's end date, because commitments are no longer sold. It is part of the legacy service tiers feature.